**Reading arguments and returning text in a C# tool**

*Claude C# SDK, `BetaRunnableTool`. How do I get the arguments, and what do I return?*

`BetaRunnableTool` is the tool type used by the tool runner, a beta helper that runs your tools when Claude calls them. Its `Run` delegate is written as `(toolUse, _) => ...`. The arguments Claude supplied are in `toolUse.Input`, indexed by parameter name: `toolUse.Input["location"].GetString()` reads a string, and `toolUse.Input["a"].GetDouble()` reads a number. To send text back, wrap a string in `Task.FromResult<BetaToolResultBlockParamContent>(...)`. A numeric answer is encoded as a string first, which the interpolation below does.

```csharp
Run = (toolUse, _) =>
{
    var a = toolUse.Input["a"].GetDouble();
    var b = toolUse.Input["b"].GetDouble();
    return Task.FromResult<BetaToolResultBlockParamContent>($"{a + b}");
},
```